To change how many TLS-terminated tunnels may be open, or how long a tunnel's handshake may take, the full sandbox mode of Anthropic's Sandbox Runtime offers two settings: `network.tlsTerminate.maxTunnels` for the cap and `handshakeTimeoutMs` for the deadline. No such adjustment exists when the HTTP proxy runs by itself with an external decider process, since the resource limits of `srt-proxy` are fixed.